**Debugging a film festival's program agent from the command line**

The night before the schedule goes to print, a festival's developer wants to inspect an agent's files on a self-hosted Claude Managed Agents server using only a terminal. Both cURL and the `ant` CLI can reach the Files API, which is in preview there, and each has its own place for the required beta.

With cURL, the value goes in a request header:

```
anthropic-beta: self-hosted-files-2026-12-09
```

With `ant`, it goes in a flag:

```
--beta self-hosted-files-2026-12-09
```

Session commands in `ant` need a second flag alongside the first, naming the Managed Agents beta:

```
--beta self-hosted-files-2026-12-09 --beta managed-agents-2026-04-01
```

Leaving off the files beta on a request that uploads, lists, reads, downloads or uses a file produces a `400` error. Commands aimed at the hosted service should not include it, because the hosted service refuses that beta.